How much data a clinical study needs is a question to think through carefully in advance, measured against the study's objectives. Each data point gathered should either support one of those objectives or serve a regulatory purpose. The guidance appears in Section 3, Objectives and Endpoints, of the FDA clinical protocol template that accompanies the clinical-trial-protocol skill in the anthropics/healthcare repository.